**How to clear common Windows snags with Claude Desktop's Code tab**

These steps are for Windows users of the Code tab, the part of the Claude Desktop app that runs Claude Code.

**During installation.** The installer may report that another installation is in progress when none is. Try running the installer as Administrator.

**Right after installation.** If PATH looks unchanged, open a new terminal window. PATH updates reach only new terminal sessions, so a terminal that was already open keeps the old value.

**At your first session.** A session is one conversation in the Code tab, and a session can run in its own worktree for isolation. Sessions of that kind need Git. When "Git is required" appears, install [Git for Windows](https://git-scm.com/downloads/win) and try again. One case calls for a different fix: on Windows, Claude Desktop versions before 1.49585.0 asked for Git before starting any local session. If you get the prompt and aren't using worktrees, update the app.

**When connecting MCP servers.** If the toggles for MCP servers don't respond, or the servers fail to connect, work through four checks:

1. Confirm that the server is configured properly in your settings.
2. Restart Claude Desktop.
3. Open Task Manager and verify that the server's process is running.
4. Read the server logs for connection errors.